A consultant who belongs to two Claude organizations is testing an esports match-recap generator and asks the developer to make sure that the right one gets the charges. With Linked billing, in the Claude Platform OAuth beta, that choice happens on the approval page at `auth.claude.com`. The page lists only the organizations of the signed-in Claude account, and whichever organization the customer selects there is the one that pays. The consultant should therefore sign in with the account that belongs to the intended organization and pick it before approving. Since this app isn't live yet, two more conditions hold. The person who approves must also set a spend cap for the app, and only people on the app's **Test users** list can link it, so the developer adds the consultant's Claude email address to that list first.